**Endpoint verification in the MCP Events extension**

Endpoint verification is the anti-flooding rule for webhooks in the Model Context Protocol Events extension (SEP-3415, created 2026-10-05, Final). A server MUST NOT start delivering to a callback URL until the endpoint's intent to receive is confirmed by one of four means: a verification handshake, a match on a server-configured allowlist, prior out-of-band verification (for example, registration and confirmation in the server's dashboard), or a well-known document published by the receiver. The client-supplied HMAC secret alone is not enough, because it defeats forged deliveries but not flooding.